Three groups take part when an organization manages Claude's connectors centrally: the identity providers that govern access, the MCP (Model Context Protocol) providers that support the standard, and the Claude customers deploying managed connections across their teams. Together they make up the ecosystem that Anthropic describes for enterprise-managed authorization.